Making the complete answer arrive sooner can delay its first token, and the reverse can happen too, so a Claude API application has to decide which wait its users notice. In the November 2, 2026 Claude Cookbook latency eval, prefetching the first lookup on Opus 5.5 at low effort with fast mode cut median task time by about half a second but pushed the first token back. Optimizing for whichever wait people actually experience is what the cookbook calls designing for perceived latency.